An online bookstore uses a Claude Haiku 4.5 agent almost entirely to edit storefront templates and write scripts. The developer has been adding home-made reminders such as "ask for a plan first" beneath Anthropic's standard prompt text, and wants something purpose-built.

The agent uses the advisor tool (beta, Messages API tool type `advisor_20260301`), which lets the executor, the model doing the task, consult a stronger advisor model. Anthropic's standard coding prompt for this tool has two parts: a timing block on when to call, and an advice block on how to treat the reply.

For Haiku executors whose work is predominantly coding or write tasks, Anthropic offers an alternative system prompt block. It is a replacement, so the developer removes both standard blocks and puts the alternative in their place. It suits this store because the agent mostly writes files and does little lookup.